Handing a resource over to be managed outside Terraform, while leaving it unarchived, calls for a `removed` block with `lifecycle { destroy = false }` in your Anthropic Terraform provider configuration. Giving a resource a new address is a different job, and `moved` blocks handle it. For the resources you can't afford to have archived by a bad plan, add this to each one:

```hcl
lifecycle { prevent_destroy = true }
```